The federation issuer is the Claude Platform resource that registers an Idira Secure Workload Access (SWA) issuer URL for Workload Identity Federation. For SWA it uses `discovery` mode, set through `jwks`. This example has tenant subdomain `acme` and trust domain `prod.example.com`, and its values apply in both the Claude Console wizard and the Admin API:

```json
{
  "name": "swa-prod",
  "issuer_url": "https://acme.secretsmgr.cyberark.cloud/api/swa/trust-domains/prod.example.com",
  "jwks": { "type": "discovery" }
}
```